A developer at a crossword-hint service sends `inference_geo: "global"` to Claude Sonnet 5 and gets a 400 error. The company once opted out of global routing, no longer needs US-only inference, and now wants global routing's better performance and availability.

The workspace was migrated from that legacy opt-out with `"us"` as its only allowed geo, so the API refuses anything else. Since the data residency requirements have changed, the fix is to add `"global"` to the allowed inference geos and make it the default. In the Claude Console, open `platform.claude.com/data-controls/residency`, select the workspace, change **Allowed** and **Default** under **Inference geo**, then click **Save** and **Confirm**. With the Admin API, send both fields in an Update Workspace request:

```json
{
  "data_residency": {
    "allowed_inference_geos": ["us", "global"],
    "default_inference_geo": "global"
  }
}
```

If the Console menus are missing or disabled, an organization admin may need to make the change.